**Q: What exactly will a customer be asked to type when they add my Claude connector with `custom_connection`?**

With `custom_connection`, where each customer supplies the OAuth client Claude should use, Claude shows a form when a user adds the connector. It can contain:

* **Server URL**, shown if your listing uses a URL pattern, an anchored regular expression such as `^https://[a-z0-9-]+\.mcp\.example\.com/mcp$`. Claude accepts the URL only if it matches.
* **OAuth client ID** and **OAuth client secret**.

You decide which of the two credentials to ask for and whether each one is required or optional. For example, you could require the client ID and make the client secret optional.